Claude Science is Anthropic's application for every digital step of life science, and it is in beta. Anthropic built it to run next to the scientist's data and to produce results that can be traced, reproduced, and defended. Its scope has a stated limit: Claude Science is intended for research use and is not designed for clinical or diagnostic decision-making.